Kenji writes a Model Context Protocol (MCP) server that transcodes video. When a connection drops in the first seconds, before any progress has been sent, the client has no marker to resume from.

SEP-1699, created on 2025-10-22 for the MCP Streamable HTTP transport, covers this moment. When a server starts a server-sent events (SSE) stream, it MUST immediately send an event made of an `id` and an empty `data` string. This first event primes the client: it now holds an event ID and can reconnect with that value as `Last-Event-ID`. Kenji's fix is to emit the priming event as soon as the stream opens, without waiting for the first transcoding update. Because SEP-1699 is a Final, historical record, the current MCP specification and its changelog remain the authority on the requirement.